Saga — Project Tracker for AI Agents supports task dependencies, which are links between tasks that express their sequencing. The plugin, listed in the Claude marketplace as a Jira-like project tracker for AI agents, blocks and unblocks tasks automatically as part of this feature. Its listing words the capability as "Express sequencing with auto-block/unblock."